The proxy in an MCP tunnel on Claude Platform (research preview) is the first place inside your network where MCP request payloads are readable. That follows from inner TLS, the encrypted session that starts at Anthropic's back end and terminates at the proxy. The cloudflared connector and the tunnel edge, Cloudflare's edge servers, lie between those two endpoints on the wire, and both see only ciphertext.